Marcus is drafting instructions for an internal reporting tool. He needs the model's reply to be a bare database query that his Python code can run, with no explanation or formatting around it, and he is unsure how to arrange the wording.

The text-to-SQL prompt in the Claude Cookbook notebook "How to make SQL queries with Claude", used with `claude-opus-5-5`, gives him a template. The schema (the table's column names and types) comes first, the instructions follow, and the user's question comes last:

```python
prompt = f"""Here is the schema for a database:
{schema}
Given this schema, can you output a SQL query to answer the following question? Only output the SQL query and nothing else. Do not wrap it in a code block.
Question: {query}
"""
```

Here `schema` holds the table description and `query` holds the plain-language question. The notebook still strips a Markdown code fence afterward, in case the model adds one anyway.